**Counter logic for `quiet_steps` and `reminders` (Python)**

`quiet_steps` counts consecutive silent steps and `reminders` counts reminders sent, in Anthropic's beta Python example for a quiet Claude agent. `spoke` is true when a step showed the user text, and `REMINDER` is the request for an update. Given `QUIET_LIMIT = 5` and `MAX_REMINDERS = 3`, five silent steps precede each reminder, and a continuous silence gets three at most.

```python
if spoke:
    quiet_steps = reminders = 0
else:
    quiet_steps += 1
if quiet_steps >= QUIET_LIMIT and reminders < MAX_REMINDERS:
    messages.append(
        {
            "role": "system",
            "content": REMINDER,
            "clear_at": "next_user_message",
        }
    )
    quiet_steps = 0
    reminders += 1
```